Shared words are an unreliable sign of relevance when selecting document chunks for a Claude prompt. The word "bug" might show up in a passage about medicine, while a passage about software speaks of "infection vectors" instead, and the user has asked, "How many bugs did engineers fix this year?" A retrieval-augmented generation (RAG) system needs a way to surface related content despite the different wording. The approach that offers this, unlike traditional keyword-based search, is semantic search.